**Three user routes for mods, and the option that closes them**

A mod, which is a plugin running code within Claude Code, can reach a session because the user alone enabled its plugin, because the user pointed `--plugin-dir` at its directory, or because Claude wrote it mid-session. Claude Code's built-in guard turns away mods from all three routes once an administrator sets the guard's `allowManagedModsOnly` option in managed settings.